**Reading and updating a Claude project's tags from Go**

The tags on a Claude project sit at /v1/organizations/apps/projects/{claude_project_id}/tags, where a GET request reads them and a POST request updates them. Either way, the Anthropic Go SDK hands back a value of type `*anthropic.BetaProjectTags`. Given the project's ID, call the beta method `Get` or `Update` on the service `client.Beta.Organization.Apps.Projects.Tags`.

```go
var query anthropic.BetaOrganizationAppProjectTagGetParams
tags, err := client.Beta.Organization.Apps.Projects.Tags.Get(ctx, claudeProjectID, query)

var params anthropic.BetaOrganizationAppProjectTagUpdateParams
tags, err = client.Beta.Organization.Apps.Projects.Tags.Update(ctx, claudeProjectID, params)
// tags: *anthropic.BetaProjectTags
```